**The workflow in my Managed Agents session is paused, so I assumed I could swap the session's `agent` config and bump the budget in one update. Neither change applied. Why?**

A paused run still counts as open. In Claude Managed Agents (beta), updating a session's `agent` fails with 400 and `error.details.error_code: "workflow_run_open"` as long as any workflow run (a background execution of the agent's multi-agent program) hasn't ended. The request is rejected as a unit, so the `budget` change you bundled with it was refused too.

Ask the agent to stop its runs, or wait until each one has its `workflow_run.status_ended` event, and then update `agent`. You can still update the underlying agent in the meantime, but the session keeps its own copy of it.